`cannot_remove_last_member` is an error code of the Claude API's Remove User endpoint (`DELETE /v1/organizations/users/{user_id}`), returned with HTTP status 400. It means that the user named in the request is the only member of the organization. The fix is to add another member first and then remove this one. The code appears in the response body under `error.details.error_code`.